**Permission destination choice in VS Code**

The permission destination choice in Claude Code for VS Code offers three options: project, user or session. Claude Code 2.1.45, released on February 17, 2026, improved this choice so that it persisted across sessions. The improvement was marked as specific to VS Code in that release.